**Answering a Claude tool call whose reasoning text is blank**

Claude asked for the Paris forecast, and the reasoning block before the call has no text. That block is still resent, signature included, when the result goes to the Claude API. Place Claude's content, untouched, after the user's original question:

```json
{
  "role": "assistant",
  "content": [
    { "type": "thinking", "thinking": "", "signature": "EqMBCkYICxIM..." },
    { "type": "tool_use", "id": "toolu_01CswdEQBMshySk6Y9DFKrfq", "name": "get_weather", "input": { "location": "Paris" } }
  ]
}
```

Then add the output, matched to the call by its ID:

```json
{
  "role": "user",
  "content": [
    { "type": "tool_result", "tool_use_id": "toolu_01CswdEQBMshySk6Y9DFKrfq", "content": "20°C, sunny" }
  ]
}
```

The question and these two entries form the request's `messages` array.